**The tool set of the Adobe Customer Journey Analytics plugin for Claude**

The Adobe Customer Journey Analytics plugin in the Claude marketplace lists 24 tools. Every name begins with a verb prefix, and the six prefixes divide the set into groups of seven, eight, one, one, three and four.

Seven tools begin with `describe_`. They are `describe_Cja`, `describe_Dimension`, `describe_Metric`, `describe_Project`, `describe_Audience`, `describe_Segment` and `describe_Calculated_Metric`. The nouns in this group are not pluralized.

Eight tools begin with `find_`, and their nouns are all plural: `find_DataViews`, `find_Dimensions`, `find_Metrics`, `find_Segments`, `find_CalculatedMetrics`, `find_Audiences`, `find_DateRanges` and `find_Projects`.

Two prefixes have one member each. The only `run_` tool is `run_Report`, and the only `search_` tool is `search_Dimension_Items`.

Three tools start with `list_`, namely `list_Component_Usage`, `list_FrequentlyUsedWith` and `list_SimilarTo`.

The last four tools on the listing use `upsert_`. They are `upsert_Segment`, `upsert_CalculatedMetric`, `upsert_Audience` and `upsert_Project`.

Adding the groups confirms the total: 7 + 8 + 1 + 1 + 3 + 4 = 24. The `describe_` and `find_` groups together account for 15 of the 24 names, so the remaining four prefixes (`run_`, `search_`, `list_` and `upsert_`) share the other nine. The listing presents the groups in the same order as they appear here, starting with `describe_Cja` and ending with `upsert_Project`.